**Q: We're about to turn on a Code retention period in Claude Desktop on 3P. I told my team to pin anything they care about so it survives. That works, right?**

No, pinning gives no protection. When `codeSessionRetentionDays` is set in Claude Desktop on 3P (third-party mode), pinned Code sessions are deleted after the idle period just like unpinned ones. Opening a session counts as use, so opening it is what keeps it from going idle.

Warn the team before you roll the key out, because deletion can start soon after the app receives the period. Tell them about worktrees as well: an unchanged worktree is deleted along with its Git-ignored files. Uncommitted work in a chosen folder is kept.